The Availability section on a Claude Platform feature's documentation page tells you whether that feature can be used on `bedrock-mantle`, the endpoint where Claude in Amazon Bedrock serves the Messages API. The Features overview is the place to find the feature's page. Within Availability, the `bedrock-mantle` endpoint is called "Amazon Bedrock", so that is the name to look for.